Marisol runs a small online shop selling handmade candles, and she wants two things in one place: a look at what other brands are advertising and a way to start her own campaigns without leaving her conversation with Claude. AdWhispr Ads, a plugin listed in the Claude marketplace, is built for that pairing. Its listing says it gives Claude competitor ad intelligence and campaign execution.

On the intelligence side, the plugin researches any brand's live Facebook and TikTok ads and finds a user's real competitors. On the execution side, it launches campaigns on Google, TikTok, and Meta from chat. Marisol could add AdWhispr Ads to Claude, study the ads of rival candle makers, and then launch a campaign for her own shop in the same chat.